A food co-op's volunteer coordinator has eight short notes on shifts, deliveries and closing duties. The developer building a Claude-based helper for volunteers is unsure where in the request those notes belong.

They can go straight into the user message. Anthropic's IT support example of retrieval, which means grounding Claude's answers in a fixed information set, does exactly that: the entries sit inside `<kb>` tags, introduced by "Here are entries from your knowledge base:". The role, the entries and the response format all share that one user prompt.

Adapted for the co-op, the user message reads:

```text
You're our Volunteer Help AI that draws on knowledge base data. Here are entries from your knowledge base:

<kb>
  <entry>
    <id>1</id>
    <title>Swap a shift</title>
    <content>1. Post on the shift board
2. Tell the coordinator</content>
  </entry>
</kb>

When helping users, always check the knowledge base first. Respond in this format:

<response>
  <kb_entry>Knowledge base entry used</kb_entry>
  <answer>Your response</answer>
</response>
```